**Which version and beta headers for the org token usage endpoint? Different per cloud?**

They are the same everywhere. The example requests for the beta Get Token Usage By Dimension endpoint (`GET /v1/organizations/analytics/usage`) send these two headers on the Claude API, on Claude Platform on AWS, and on Google Cloud (Anthropic managed):

```
anthropic-version: 2026-10-21
anthropic-beta: analytics-usage-cost-2026-08-24
```

What changes between the platforms is the host and the authentication. The Claude API takes a Bearer API key, Claude Platform on AWS uses AWS SigV4 signing and also sends an `anthropic-workspace-id` header, and Google Cloud takes a Bearer access token printed by `gcloud`. A shared client can therefore keep both header values constant across all three.